Reorganizing a photo-gallery project means creating folders, moving dozens of components and fixing imports. Paolo, a freelance front-end developer, is happy for all of that to happen unattended inside the project, but he still wants a say before anything else runs on his laptop.

Accept Edits mode in Claude Code matches that split. This permission mode auto-approves file edits, along with a fixed set of filesystem Bash commands like `mkdir`, `touch`, `rm`, `mv`, `cp` and `sed`, when the paths lie in the working directory. Paolo should notice that `rm` is in the set, so deletions inside the project go through without a question.

On his own computer, two things still prompt: other Bash commands that aren't read-only, and paths that are out of scope. That statement covers local sessions; cloud sessions are described separately under Claude Code's permission modes.